**The "Use a custom connector" link in Claude Tag admin settings**

"Use a custom connector" is a link on the preset connection forms in Claude Tag admin settings. It was announced with the Claude Code 2.1.267 release on September 9, 2026. An admin who is on a preset form can follow the link to switch to a custom connection, and does not need to start over to make the switch.